# Plugin ownership, access records and the Activity Feed

A plugin in a Claude Enterprise organization is owned either by the organization or by a member. In the Plugins API, which is limited to Claude Enterprise organizations without HIPAA readiness enabled, ownership determines how access is expressed and what the Compliance API Activity Feed records.

## Access

Organization-owned plugins use installation settings, which state who can use the plugin across the organization or within a group. A member-owned plugin has shares instead, and asking an installation-settings endpoint about it yields `404`.

## Who changed a setting

A `plugin_installation_setting` object has no `id`; the pair `(plugin_id, target)` identifies it. It holds no actor either. The actor is found on the corresponding `plugin_installation_preference_updated` activity event. Because setting a value leaves the plugin's `updated_at` untouched, that timestamp does not reveal the change, while the Activity Feed does record it.

## Who downloaded an archive

Downloads are tracked less completely. When a member-owned plugin's archive is fetched through the API, the feed can log a `claude_plugin_archive_accessed` event. The event refers to the key (as `api_actor`), the plugin, its marketplace, the version and the owning member, all by ID and with no names. Fetching the same archive again can produce a further event.

Two limits apply. The files are returned whether or not an event is written, so a missing event does not show that no download took place. Downloads of organization-owned archives are not recorded at all. The feed therefore cannot serve as a full list of downloads.